The Datadog connector for Claude includes one search tool each for hosts, services, service dependencies and dashboards. In that order, they are `search_datadog_hosts`, `search_datadog_services`, `search_datadog_service_dependencies` and `search_datadog_dashboards`. These four sit among the 24 tools on the connector's Claude marketplace listing, which says it is for debugging and resolving issues using Datadog telemetry.